**Review of a help desk repair plan for Claude Desktop on 3P**

A technician proposed this plan for a user whose move to a new device in Claude Desktop on third-party (3P) left gaps. The export file came from a version before 6.28899.2.

> 1. Reimport to restore the files of the project the user merged into another project.
> 2. If that fails, copy the folder over the same-named one on the new device.
> 3. Save live artifacts as PDF so they keep working.
> 4. Click **Remove** on the earlier import; reimporting reconnects scheduled tasks.

**Step 1 won't work.** A later import doesn't bring a merged project's files. The user has to copy the project's folder from the old device and add it to the project that it was merged into.

**Step 2 needs a location and a warning.** The path appears under **Storage folder** in **Settings > Desktop app**, or under **Cowork files** in **Settings > Cowork** before 19.9903.0. By default, the project's folder sits in **Projects** at that path. The copy must not replace a same-named folder on the new device.

**Step 3 overstates the result.** The PDF captures the page's current look and isn't interactive. To make one, open the artifact, click **⋯**, select **Export**, and click **PDF**, or before 20.3155.0, click **⋯** and **Download as PDF**. Designs and slide decks are saved by exporting them to a file.

**Step 4 is wrong about tasks.** **Remove**, under **Import history**, can't be undone. It leaves scheduled tasks and memory outside projects in place, but a Claude tab scheduled task from a removed project stays without a project even after the new import.